An office manager is organizing a team retreat and considering a travel-planning add-on for Claude. Before adding it, she wants to know exactly which tools it brings, so she can tell her colleagues what they are getting.

The plugin she is looking at is TravExp, which creates interactive travel itineraries directly in Claude. Its page in the Claude marketplace lists two tools:

- `generate_itinerary`
- `text_to_itinerary`

The page gives these tool names without parameters or individual descriptions. It does describe what the plugin as a whole lets a user do: start a new trip plan, or turn any Claude-generated itinerary into a TravExp experience. The manager can therefore report that TravExp provides two tools, `generate_itinerary` and `text_to_itinerary`, and she can check both names under the "Tools" heading at claude.com/marketplace/plugins/travexp.